**Labeling an empty cell in a preferences report**

"None saved" is the wrong label for a blank preferences cell; "not set or not visible" matches what is known. A member may have written instructions for Claude and still be left out of the list or shown with `null`, and the response looks identical to that of someone who wrote nothing. The cause is withheld instructions, which the Claude Compliance API's beta user preferences endpoint for Claude Enterprise organizations does not distinguish from unset ones.